Reading all of an organization's chats, files, and projects is possible for any key that carries one particular scope. For that reason the scope should stay off the key that sets tags on claude.ai projects through the beta project tag endpoints, even when the same workflow needs both abilities. If project IDs are looked up with the Compliance API, one key does the lookup and a different key does the tagging. The scope to keep isolated on the lookup key is `read:compliance_user_data`.